Priya runs IT for a small architecture studio. Several designers start a local file-browsing tool from their terminals for Claude Code, and she wants her approved list to name that exact program rather than whatever label a designer typed for it.

Claude Code's `allowedMcpServers` and `deniedMcpServers` lists filter which MCP servers can load, and a local (stdio) server is identified in them with a `serverCommand` entry. The entry puts the command and every argument into a single array:

```json
{
  "allowedMcpServers": [
    { "serverCommand": ["npx", "-y", "@modelcontextprotocol/server-filesystem", "."] }
  ]
}
```

When a designer configures a server, Claude Code takes the command and arguments from that configuration and compares them with this array. A `serverName` entry would match only the user-assigned label, which anyone can choose, so Priya identifies the server by command. The same entry shape works in `deniedMcpServers`.